A personal-training app makes just one function call per conversation: it saves a workout plan in which each session contains exercises and each exercise has its own settings. The developer wonders whether enforcing the argument format is only worthwhile for long-running agents.

Agentic workflows are only one reason to choose strict tool use in the Claude API. It also fits when tool parameters must be validated, when function calls must be type-safe, and when a tool is complex and has nested properties. The workout tool matches all three.

The developer writes the nested structure into the tool's `input_schema`, staying within the supported subset of JSON Schema, and adds `"strict": true` at the top level of the definition. With a supported model such as claude-sonnet-5-6, `input` follows that schema when the stop reason is `tool_use`.